**Do the plugin files have to change after a finished scan blocks them?**

The answer depends on the result. Where the content scan raised a concern, there are two ways forward: edit the files and store them as a new version, or accept the concern by having the failed scan allowed in claude.ai. Claude Platform's Plugins API reports that case as `completed` with `fail`, with the main concern in `reason`. The other finished result calls first for nothing more than storing a new version, with support as the next step if the result repeats and the files have nothing to change. That one is `completed` with `unknown`.